**How to handle a waitlisted class with the RailCore connector**

These steps use RailCore, the Indian Railways connector in the Claude marketplace, to look for a seat and then follow a booking.

1. **Check the class you want.** Ask Claude for seats and fares in a travel class. Avoid IRCTC's nightly maintenance window, roughly 11:45 PM to 12:20 AM IST, because RailCore's seat checks pause during it.

2. **Look at confirmed alternatives.** If the class is waitlisted, RailCore shows confirmed options in four directions: a nearby halt, a different day, a different class or a different train.

3. **Book on IRCTC.** RailCore cannot book, cancel or pay for tickets. It is independent of both IRCTC and Indian Railways and is not affiliated with either, so the purchase happens on IRCTC.

4. **Check and track the PNR.** The PNR is your booking's reference. RailCore can report its status, and it can track it so that you receive an alert when the waitlist moves or when the chart is prepared.

5. **Watch the train.** RailCore can also watch a train and let you know when it reaches a station.

The connector's listed tools for seats, fares and PNRs are these six:

```
check_seat_availability
find_confirmed_seats
get_fare
check_pnr_status
track_pnr
stop_tracking_pnr
```